**Q: My agent needs to watch a dozen different things through MCP events. Do I bundle them into one stream and update the list as it changes?**

Each subscription gets its own stream. The MCP Events extension (SEP-3415, created 2026-10-05) lets a client hold several concurrent `events/stream` requests open, one per subscription. Adding a subscription means opening another stream, and removing one means cancelling just that stream while the rest keep running.

Mind the connection cost. On HTTP/1.1 every stream consumes a TCP connection, so a client with many subscriptions effectively depends on HTTP/2 multiplexing. On stdio the streams share stdout, and you separate them by `_meta["io.modelcontextprotocol/subscriptionId"]`, which holds the `id` of the originating request.